A member who wants several related Cowork tasks grouped with their own files, links, instructions, and memory can put them in a project. Owners have nothing extra to switch on, because Claude Cowork projects come without separate admin controls and reach anyone who has Cowork. The member's Claude account holds projects for cloud sessions, which run on Anthropic's infrastructure, while the user's computer holds project data for local sessions, which run on that machine. This describes Team and Enterprise organizations that show Chat and Cowork as separate options.